# Sequence of a `/subpoena-triage` run

Anthropic's claude-for-legal repository contains the `litigation-legal` plugin, whose subpoena-triage skill takes a subpoena served on the company through classification, analysis and a written plan. Its instructions to Claude run in this order.

1. **Read.** The subpoena is read from the path provided.
2. **Classify.** It is assigned one of five types: third-party-docs, third-party-depo, party, CID (civil investigative demand) or grand-jury.
3. **Check for a grand jury.** A grand jury subpoena ends the run. Claude is to stop and escalate as the plugin's `CLAUDE.md` directs, flagging it for immediate criminal-counsel escalation.
4. **Load context.** From `~/.claude/plugins/config/claude-for-legal/litigation-legal/`, the file `matters/_log.yaml` provides related-matter lookup and legal hold status for the portfolio cross-check, while `CLAUDE.md` provides the regulator landscape, house privilege conventions and escalation norms.
5. **Research the rule.** The workflow's Step 0 comes before analysis. Claude is to research the applicable rule of civil procedure for the forum (FRCP 45 in federal court, the state equivalent elsewhere) and for the subpoena type. The items to identify are place-of-compliance limits, objection deadlines, privilege-log requirements and who bears costs. Citations need pinpoint references, and currency must be verified because rules and local variants change.
6. **Analyze.** Key fields are extracted, and scope, burden and privilege are assessed. The products are an objections framework, a compliance plan and a deadline calendar.
7. **Write.** The result is saved as `~/.claude/plugins/config/claude-for-legal/litigation-legal/inbound/[slug]/triage.md`. The subpoena is copied or linked into that same `inbound/[slug]/` folder as `incoming.[ext]`.
8. **Hand off.** The skill then points to follow-on commands in the plugin where their conditions are met.